The `system` field on `POST https://api.anthropic.com/v1/agents` holds the system prompt of an agent in Claude Managed Agents (beta, header `anthropic-beta: managed-agents-2026-04-01`). It is a string placed at the top level of the request body, next to `name`, `model` and `tools`. A raw HTTP body for a code-review agent on `claude-opus-5-6` can carry these fields:

```json
{
  "name": "Code Reviewer",
  "model": "claude-opus-5-6",
  "system": "You are a senior code reviewer. Be thorough and constructive."
}
```

The `tools` array, omitted above, goes at the same level as those three fields.